**Q: I'd assume the hardest part of getting AI coding assistants adopted at Stripe was the technical side. Was it?**

It wasn't, according to Anthropic's customer case study on Stripe's Claude Code rollout, which says the biggest challenge was educational rather than technical. Engineers initially came to AI assistants with unrealistic expectations and treated them as replacements for themselves instead of as collaborators. Scott MacVicar, who leads Stripe's developer infrastructure team, described the consequence: "People think it is a replacement for themselves and then don't quite give it the right amount of context." For his team, the case study adds, the work of educating engineers is as important as the tooling itself.